**`calculate_mrr` in the Claude Cookbook RAG guide**

`calculate_mrr` is a Python function in the Claude Cookbook guide "Retrieval augmented generation" that produces the Mean Reciprocal Rank (MRR) contribution of a single query. It receives the ordered list of retrieved links and the set of correct links. Positions are numbered from 1, the function returns `1 / i` at the first link that appears in `correct_links`, and it returns 0 when none of the retrieved links is correct.

```python
def calculate_mrr(retrieved_links: list[str], correct_links: set[str]) -> float:
    for i, link in enumerate(retrieved_links, 1):
        if link in correct_links:
            return 1 / i
    return 0
```